**Q: "Fast mode" on the Claude API means the first token arrives sooner, yes? That's the number my team tracks.**

Don't assume so from the name. Output tokens per second and time to first token are different measures, and `https://platform.claude.com/docs/en/build-with-claude/fast-mode.md` explains what fast mode speeds up in terms of those two. Compare that explanation with your team's metric before you commit.

For budgeting, the page says which tokens fast mode's pricing applies to. For eligibility, it lists the supported models and which of them need a beta header, along with platform availability and access. For integration, it covers what fast mode can't be combined with, its rate limits, its interaction with caching and the fallback pattern.